A web agency looks after sites for six wineries, and each winery's code needs different GitHub credentials. The agency's plan is to keep six near-identical copies of its agent, one for each secret.

One agent is enough in Claude Managed Agents (beta), because the agent definition holds no authentication token. It declares only the GitHub MCP server's URL, `https://api.githubcopilot.com/mcp/`. The token that clones and pushes travels with each session, as `authorization_token` on the `github_repository` resource. In Python:

```python
session = client.beta.sessions.create(
    agent=agent.id,
    environment_id=environment.id,
    resources=[
        {
            "type": "github_repository",
            "url": "https://github.com/agency/hilltop-winery",
            "authorization_token": "ghp_your_github_token",
        },
    ],
)
```

The next winery's session reuses `agent.id` with another URL and token. API responses do not echo the token, so the agency cannot read it back from the session.